Anton Biryukov, a Staff Software Engineer quoted on Anthropic's Claude Code product page, described a workflow that begins in a notebook. He said he can write EDA code there, meaning code for "pulling data, training a model, and evaluating it with basic metrics", and then ask Claude to convert it into a Metaflow pipeline. By his account, the process "saves 1-2 days of routine (and often boring!) work per model."